**Can I list my Managed Agents sessions through AWS or Google Cloud, or only through api.anthropic.com?**

You can use either cloud. The List Sessions endpoint of the Claude API (`GET /v1/sessions`, a beta endpoint called with the `managed-agents-2026-04-01` beta header) is also available on Claude Platform on AWS and on Google Cloud (Anthropic managed). Each platform has its own URL and its own way of authenticating.

- **Claude Platform on AWS:** the host is `aws-external-anthropic.$AWS_REGION.api.aws`, and requests are signed with AWS SigV4 using your AWS credentials.
- **Google Cloud (Anthropic managed):** the host is `claude.googleapis.com`, the path includes your project and workspace, and requests carry a Google Cloud access token as a bearer token.

For comparison, the direct call to `https://api.anthropic.com/v1/sessions` sends `Authorization: Bearer $ANTHROPIC_API_KEY`.